On both general finance and reasoning, one model came out strongest among the finance-first models that a customer of Anthropic had tested. The customer summed up the result with the words "It's a notable step up." That verdict, which appears as a customer quotation on the Claude for financial services page published by Anthropic, refers to Claude Fable 5.